**Q: Apart from the header, title and rating box, what goes on page 1 of a report from the initiating-coverage skill? And what are the letters after the years?**

A: The skill's quality checklist, in Anthropic's anthropics/financial-services repository, asks for three more things on the first page of an initiation report. One is 3-4 paragraph-length bullets that use the ■ character and bold headers. Another is a financial and valuation metrics table covering 2-3 years historical and 2 years projected. The last is a source line on every visual. The letters separate reported years from projected ones: an "A" suffix marks actuals and an "E" suffix marks estimates. That notation applies to the page 1 table and to all years throughout the report.